**I moved from Claude Opus 4.6 to Claude Opus 4.7. Same prompts, same listed price per token, yet my token counts jumped. Why?**

The tokenizer changed. A tokenizer splits text into tokens, the pieces a model processes. Claude 4.7 and later models, along with Claude Mythos Preview (`claude-mythos-preview`), use a newer one that produces approximately 30 percent more tokens for the same text than earlier Claude models.

Text that came to 10,000 tokens on Claude Opus 4.6 would be roughly 13,000 on Claude Opus 4.7, although both list base input at $5 USD per million tokens. The 30 percent figure is approximate, so measure your own requests with Token counting and the new model's ID.